**What do "Connected" and "Connection failed" mean next to a key in the Claude Console?**

They are the two outcomes of verifying a customer-managed encryption key (CMEK) on Claude Platform. Once you have added the key, find it in the **Encryption keys** list on the Data retention page and click **Verify** beside it. **Connected** tells you the check passed. **Connection failed** tells you it did not.

With a Google Cloud KMS key, one known cause of failure is the organization label: verification fails unless the key has `anthropic-org-<ORGANIZATION_UUID>` set to `true`, with your Anthropic organization ID in lowercase. Run the check before you attach the key to a workspace, which is a separate step that can't be undone.